`main.log` is the file where Claude Desktop records sign-in error messages for Google's remote MCP servers, such as the BigQuery server. It is located in the logs directory on the user's device. In a deployment on third-party inference, the messages `client_secret is missing` and `invalid_client` both show up there, and each points to a problem with the OAuth client secret in the server's entry.